While reviewing a pull request, Mei, a team lead at a market-research firm, sees an nginx location for the firm's Zoom Realtime Media Streams (RTMS) app that contains a single `proxy_pass` line. The location carries the app's WebSocket connection, and she asks what else belongs there.

The RTMS quickstart in the Zoom plugin from Anthropic's knowledge-work-plugins repository puts three more directives in its WebSocket proxy block, after `proxy_pass`:

```nginx
proxy_http_version 1.1;
proxy_set_header Upgrade $http_upgrade;
proxy_set_header Connection "upgrade";
```

The first makes nginx proxy with HTTP/1.1. The other two pass the upgrade headers to the backend: `Upgrade` takes its value from `$http_upgrade`, and `Connection` is set to the literal `"upgrade"`. Mei asks the author to add all three inside the location, which the quickstart's example names `/my-app/rtms-socket`, with `/my-app` standing in for the real prefix.